`only tool_result blocks are allowed` is part of the 400 `invalid_request_error` that the Claude API returns, with programmatic tool calling, when text or other content follows the `tool_result` blocks in a follow-up user message. The same mistake gets different wording after a mixed `tool_use` response, where a client tool (run by your code) was called alongside a server tool that is still waiting. For web search, that message includes ``was found without a corresponding `web_search_tool_result` block``, and other server tools put their own names in it. The extra content fails because it ends Claude's turn while the server tool is pending.